Priya maintains a design system and has written several skills for Claude Code, which are prompts handed to Claude and invoked with a slash name. Whenever two of them apply to the same job, she sends two messages and retypes the same request in each.

At the Claude Code terminal prompt she can put both skills at the start of one message:

```
/skill-a /skill-b do XYZ
```

Claude Code loads both skills and passes the trailing text, `do XYZ`, to each of them as arguments. Priya substitutes her own skill names and writes the request once, after the last name. The limit is six skills chained in a single message, and the chain has to open the message, because Claude Code recognizes commands only at the start.